**Q: I have the ID of one of our workload identity federation rules. How do I look up just that rule through the Claude API?**

Call the Get Federation Rule endpoint and put the ID in the path:

```
GET /v1/organizations/federation_rules/{federation_rule_id}
```

The endpoint retrieves a single rule and returns it as a `FederationRule` object. That object is the authorization rule that binds an external OIDC identity to Anthropic. Rule IDs begin with `fdrl_`, and the ID is the only path parameter.

Check your credential before you send the request. Get Federation Rule requires an OAuth access token with the `org:admin` scope, and it does not accept Admin API keys.